**Q: If I change something in the Claude for Government setup wizard, do I need to repeat it on the regular admin pages? I assumed the wizard kept its own separate settings.**

There's no need to do it twice. The Claude for Government organization setup wizard makes the same changes as the matching pages in the organization admin portal, so it is another route to those settings rather than a separate copy of them. Products are a good example: the switches that you set in the wizard's **Products** step, which control the Claude applications your members can sign in to, can be changed later from the portal's Config page.